**My understanding is that the Claude connector for Padlet doesn't properly handle Sandbox boards. Correct?**

That is correct. The Padlet connector for Claude does not yet fully support Sandbox, which is Padlet's whiteboard format. It does work with Padlet's other board formats. The wording on the marketplace listing is "does not yet fully support", so the limitation is stated for Sandbox alone and as a current state. If you plan to manage a board through Claude, one of the other formats is the one the connector works with.